**Q: One of my eval cases has no baseline score. I didn't pass any ablation flag and it doesn't resume a conversation. What else could cause that?**

Claude Code may not have found a plugin for that case. When the `claude plugin eval` target is a path, such as `.`, a case whose plugin Claude Code couldn't locate runs one arm by default. A case normally runs two arms, one with the plugin loaded and one without, and reports `Δ` as the first score minus the second. With a single arm it gets no `W/OUT` score and no `Δ`. The other two causes are the ones you ruled out: `--ablation none`, and a `context.history_file` case on a path target. Plugin evals require a directory with a `plugin.json` or `.claude-plugin/plugin.json` manifest, or a skills-directory plugin.